Re-uploading the playbook for every new contract is avoidable when reviewing agreements with Claude Cowork. The playbook, instructions and memory can remain attached from one contract to the next. To get this, take the working folder that was added with **+ Add folder** in the Claude desktop app, the one holding the MSA and the playbook, and save it as a project.